`isDefaultSelected` is a field of an object entry in `allowedWorkspaceFolders`, the managed configuration list of folders that users may attach in Claude Desktop on third-party (3P). When it is `true`, the folder appears already selected on the new-task page and the trust prompt is skipped. The selection is not locked, since users can remove the folder.

```json
{"path": "~/Documents/Claude", "isDefaultSelected": true}
```